**I run outbound for a small team on La Growth Machine. If I hook it up to Claude, what can Claude actually do with our data?**

According to La Growth Machine's Claude marketplace listing, the extension gives Claude direct access to your La Growth Machine (LGM) data. Five activities are named: listing campaigns, analyzing performance, exploring leads, reading conversations, and saving AI-generated preferences. For a team like yours, that means you could ask Claude which campaigns exist in your account, how they are performing, or what a lead has said in a conversation, and Claude would draw on your LGM data to answer.